Cost, accuracy and response time decide which Claude model fits a support chatbot, and the choice depends on how a team weighs them against one another. An insurer launching its first chat agent may want a reasonable result on every count, with no single factor dominating. For that balanced outcome, the model to begin with on Claude Platform is Claude Opus 5.6.